Which model should a new customer service agent on the Claude API run on first? The answer depends on how cost, accuracy and response time trade off, and most teams care about all three at once. Some support work also involves long conversations with many steps, where the model has to reason deeply from the opening question to the resolution. For a balance of the three factors, with the ability to handle even those most complex scenarios, start with Claude Opus 5.6.